# Code review: team notes for multi-agent work in Claude Code

A pull request adds these notes for a team running Claude Code 2.1.183 or later:

```
1. export CLAUDE_CODE_EXPERIMENTAL_AGENT_TEAMS=1
2. Call TeamCreate first, and TeamDelete when finished.
3. Pass team_name on every Agent call.
4. Permission rules can't see which model a subagent uses.
5. In -p runs, discard stderr.
```

**Line 1: keep.** Agent teams are experimental and depend on this variable.

**Line 2: delete.** Version 2.1.178 (June 15, 2026) removed the `TeamCreate` and `TeamDelete` tools. With the variable set, each session has a single implicit team and needs no setup step.

**Line 3: replace.** The Agent tool still accepts `team_name` but ignores it. Teammates are spawned directly with the Agent tool's `name` parameter.

**Line 4: incorrect.** The 2.1.178 release added `Tool(param:value)` permission rules, which match a tool's input parameters and support the `*` wildcard. To block Opus subagents, the team can use:

```
Agent(model:opus)
```

The notes could also mention a related change for anyone using auto mode. From 2.1.178, the auto mode classifier evaluated subagent spawns ahead of launch, which closed a gap that had let a subagent request a blocked action with no review.

**Line 5: reconsider.** Version 2.1.183 (June 19, 2026) added a warning for when the requested model is deprecated or has been automatically updated to a newer model. In print mode (`-p`) the warning goes to stderr, and it also covers models set in agent frontmatter. Throwing stderr away would hide that notice from whoever maintains the team's agent definitions.